# Troubleshooting Claude Tag Update Bundle

These entries cover `POST /v1/organizations/claude_tag/bundles/{bundle_id}`, the beta Claude API endpoint that changes the name, description, or instructions of a Claude Tag Bundle. A Bundle is a named set of access that Claude can use in Slack.

**The update succeeded, but Claude still follows the old instructions.** Check when the session began. A session that was already running at the time of the change keeps the instructions it started with. Only sessions that start afterward use the new text, so test the change in a new session.

**My edit has been replaced by different text.** Someone or something may have updated the same Bundle after you did. Between two updates, the later one wins. Agree on the wording with the other editor, then send it again.

**The request fails with 400, 403 or 409.** Read `error.details.error_code` in the response body and match it to this list:

- HTTP 400: `bundle_attachment_not_supported`, `bundle_on_call`, `cmek_not_ruled_out`, `cmek_operation_unsupported`
- HTTP 403: `api_key_scope_missing`, `claude_tag_writes_not_enabled`, `compliance_configuration_restricted`, `organization_level_scoped_api_key_required`, `remote_sessions_not_enabled`
- HTTP 409: `slack_channel_set_up_settings_conflict`

Four codes share status 400 and five share status 403, so the status alone does not identify the problem. Include the exact code when reporting a failure to a teammate.

**The failure matches none of those codes.** Update Bundle, like any method of the Claude API, can also return the general HTTP errors, so the list above is not the full set of possible failures.